One permission isn't limited to a folder, and that catches the eye of an engineer at a ferry-ticketing company whose Claude booking agent runs under Enterprise Frontier Safeguards (EFS, in beta). He is reading the IAM roles that give Anthropic access to the Amazon S3 bucket used for customer-owned storage.

The permission belongs to the `maintenance` role, which can list unfinished multipart uploads anywhere in the bucket. Its work on objects is tied to prefixes. Under `slab/`, `media/` and `slab-manifest/`, it reads objects, writes them and adds delete markers. It lists those three prefixes along with `inventory/`. On the bucket's KMS key, it has `kms:GenerateDataKey` and `kms:Decrypt`. Removing an object version is something `maintenance` never does, so the engineer can record delete markers as the only kind of deletion it performs.